Moving Claude traffic from one cloud platform to another can change how the identifier for your end customer is examined. Some platforms check this user profile ID on every request, but not all of them do, so what you observed on one may not carry over. As an illustration, a Microsoft Foundry deployment hosted on Anthropic returns a `400` for an ID from your Claude API organization until the organization link exists. On Claude Models on Google Cloud (Google managed) and Amazon Bedrock, by contrast, success is no confirmation that the ID matches a profile of yours.